**Our OAuth app is Active but limited to our own organization, and we sent a connector request earlier that's still pending. Can we ask for sign-up review now?**

**Answer:** Usually not yet, for two reasons. Anthropic reviews a connector before it turns on the **Continue with Claude** dialog box (signing in with Claude is in beta). That review is usually requested when the app is **Active**, **Who can link** reads **Any Claude user**, and no other review is open.

Your app is limited to your organization, so open it to other people first. Your earlier connector request also counts as an open review. For an app still in **Testing** status, the first step would be publishing it for review.